**Claude made me an interactive page in Claude Desktop on 3P. I thought these were stuck inside the app. Any way to get a file out?**

There is. An interactive page that Claude saves on your device is called a live artifact, and in Claude Desktop on third-party (3P) 20.3155.0 or later you can export it. Open the live artifact's **⋯** menu, choose **Export**, and pick one of three formats: PDF, HTML, or Markdown. If you don't see **Export** in that menu, check your version of Claude Desktop, because exporting a live artifact needs 20.3155.0 or later.